**A $0.20 difference per session from timing alone**

The same effort switch and added tool differed by $0.20 USD per session depending on when they happened. Anthropic measured a triage agent on Claude Sonnet 5 on August 24, 2026, at list prices with the 5-minute cache. Staying at default effort with no changes cost $0.81 USD. Moving from low to default effort and adding a tool at requests 12 and 17 cost $0.95 USD. The $0.75 USD result, which includes low-effort requests beforehand, came from batching both changes on the first request after the first compaction.